Railway's linked billing (beta), which lets a Claude Platform organization billed directly by Anthropic be linked in Railway, offers two ways to pay for Claude usage there. A customer can use an existing Anthropic commitment or pay as you go. Two limits apply: some credits can't be used, and any subscription that Railway charges is billed separately.